**To cut request volume I was going to set `memory_sync_interval=None` on my Python `EnvironmentWorker`. I figure that loads memory once at the start and skips the periodic sync. Is that right for self-hosted Managed Agents?**

It isn't. `None` switches off memory support altogether, as do `null` for `memorySyncIntervalMs` in TypeScript and a negative `MemorySyncInterval` duration in Go. The worker then downloads no memory stores and syncs nothing.

A session that has stores attached still runs on such a worker, just without them. Its system prompt continues to describe those stores, so the agent is told about memory that was never put on disk. Reserve this setting for workers whose sessions never attach a memory store. For fewer requests with memory still working, choose an interval longer than the 15 s default.